**Migration log: a TypeScript service leaves Vertex AI**

The target is Claude Models on Google Cloud (Anthropic managed), the Anthropic-operated Claude API at `claude.googleapis.com`.

**Entry 1.** Reviewed data location before touching code. The service called a regional Vertex AI endpoint, and neither regional nor multi-region endpoints have an equivalent on the target, where the location stays `global`. The team found no location requirement. Had US-only inference been needed, each request would set `inference_geo: "us"`.

**Entry 2.** Finished first-time setup and granted `roles/claude.user` to the developers. Installed the beta client with `npm install @anthropic-ai/google-cloud-sdk` and replaced the Vertex client:

```typescript
import { AnthropicGoogleCloud } from "@anthropic-ai/google-cloud-sdk";

const client = new AnthropicGoogleCloud();
```

Set `ANTHROPIC_GOOGLE_CLOUD_PROJECT` and `ANTHROPIC_GOOGLE_CLOUD_WORKSPACE_ID`. Searched the configuration for older model IDs of the form `<model>@<date>` and rewrote them as `<model>-<date>`.

**Entry 3.** Local runs succeeded after `gcloud auth application-default login`, which feeds Application Default Credentials, the mechanism the client uses to get its Google access token.

**Entry 4.** The deployed build returned 403. Such a response can originate with Google, so two checks came first. The `claude.googleapis.com` service was enabled on the project. The caller, however, was no longer a developer: on Google Cloud the credentials resolve to the attached service account, which had neither `roles/claude.user` nor `roles/claude.admin`. Granting `roles/claude.user` fixed it.

**Entry 5.** Notes for other environments: a key file goes in `GOOGLE_APPLICATION_CREDENTIALS`, and Google's Workload Identity Federation or service account impersonation would also work. Any tool calling organization-level routes under `/v1/organizations/` needs `roles/claude.admin`.